**Parallel helpers each copy the whole repository**

Farah asks Claude Code to split a feature in two: one helper updates the server while another updates the website. Each helper runs in its own isolated checkout, and each checkout holds the full monorepo.

Those helpers are subagents, parallel Claude instances spawned for subtasks. The `worktree.sparsePaths` setting is particularly useful for subagent worktree isolation, because every subagent that runs in a git worktree gets a lightweight checkout instead of the full tree.

All worktrees in a session share the same `sparsePaths`. Since one subagent needs `packages/api/` and the other needs `packages/web/`, Farah lists both:

```json .claude/settings.json
{
  "worktree": {
    "sparsePaths": [
      ".claude",
      "packages/api",
      "packages/web"
    ]
  }
}
```

Both subagents then receive both packages, along with the repository's root-level files.